The `tools` entry shown here keeps the built-in agent toolset of Claude Managed Agents (beta `managed-agents-2026-04-01`) and removes `bash`, `web_fetch` and `web_search`. Its `default_config` turns the tools on and sets the `auto` permission policy, and its `configs` array lists the three exceptions. Because `auto` can pause a call for approval, an unwatched run should get `deny`, and paused calls should never all get `allow`.

```json
{
  "type": "agent_toolset_20260401",
  "default_config": {"enabled": true, "permission_policy": {"type": "auto"}},
  "configs": [
    {"name": "bash", "enabled": false},
    {"name": "web_fetch", "enabled": false},
    {"name": "web_search", "enabled": false}
  ]
}
```